Scope names for the Zoom Workforce Management API are defined per operation, and they are frequently granular. This note comes from `workforce-management.md`, the endpoint reference in the Zoom plugin of Anthropic's `knowledge-work-plugins` repository. Its endpoint tables give methods, paths, summaries and operation IDs, and for scopes it points elsewhere: "Check the API Hub operation page for the exact scopes before implementation."